**Chatty question, sorry! My Claude calendar assistant likes to request `create_event` and `invite_guests` in one response, though the second needs the first. Is there prompt wording for that?**

There is. Add this sentence to your system prompt:

```text
Only batch tool calls that are independent of each other.
```

With parallel tool use in the Messages API, Claude can return several `tool_use` blocks per turn, and this line reduces how often dependent calls land in the same batch. It lowers the frequency without guaranteeing zero, so keep handling the case in code. Either run the batch in order, stop at the first failure and return `is_error: true` for unrun calls, or run concurrently and return `is_error: true` with the natural error message when a prerequisite wasn't finished.